Olu builds warehouse software on a native Windows laptop. He made a partial clone of a large repository to save time, and his Claude Code session is set to Claude Opus 5. He wants to learn which old bugs automated review would have missed.

Claude Code's `/eval-builder` (public beta, v2.1.346 or later, Claude subscription) answers that by running `/code-review` on past pull requests, but Olu has three things to sort out first:

* **Repository:** it needs a full clone of a Git repository whose history includes bug fixes or reverts, so he clones again in full.
* **Model:** code review evals need a session model other than Claude Opus 5 to run and score the reviews. He switches to Claude Opus 5.5.
* **Shell:** on native Windows, code review evals need Git Bash.

The model and Git Bash requirements are specific to code review evals.